# Glossary for teams new to Anthropic-managed Claude on Google Cloud

**Claude Models on Google Cloud (Anthropic managed).** The Google Cloud platform for Claude that Anthropic itself operates. Its feature set follows the first-party Claude API, apart from a list of exceptions specific to it.

**Claude Models on Google Cloud (Google managed).** The name Anthropic's docs give to Claude on Google's Vertex AI. It is a different platform, and what Vertex AI supports says nothing about the Anthropic-managed one.

**Not supported.** A definite "no". MCP tunnels carry this status on the Anthropic-managed platform. They aren't in beta there and aren't awaiting verification, so an application built around them can't use them on this platform.

**Unconfirmed.** Not verified in either direction. Thinking block-binding controls are one such feature on the Anthropic-managed platform. To resolve the status, open the feature's documentation page. When no page exists, or the page never names this platform, the feature remains unconfirmed: say so to whoever depends on it, and test it before relying on it.

**API spans (destinations).** The part of OpenTelemetry tracing that covers API calls. Its availability on the Anthropic-managed platform hinges on one check: the API tracing documentation page has to name the platform. Otherwise, treat it as unavailable.

**`inference_geo`.** The request parameter for data residency. On the Anthropic-managed platform it defaults to `"global"`. Setting `"us"` keeps that request's inference in the US and costs 1.1x the price.

**Workspace geo settings.** Read-only on the Anthropic-managed platform. They can't be edited to change the default, which is why `"us"` has to appear on each request that should run US-only.